**Measuring skill use on a given day with the Claude API**

To learn how much each skill was used in an organization, a client can request a per-skill report from the Claude API's Analytics endpoints. The report is for a given day, and a client moves through it with cursor-based pagination. The name of the endpoint is Get Skill Usage, and the request line is:

```http
GET /v1/organizations/analytics/skills
```